**Retrying `/usage` keeps returning a rate limit time**

If pressing `r` in Claude Code's `/usage` screen returns an identical rate limit notice each time, the time named in it hasn't arrived yet. Only the fetching of plan limits is on hold; the notice places no limit on working with Claude. Wait until the stated time has passed, then press `r` for up-to-date figures. The notice takes a form such as `rate limited until 3:14am`.